**Glossary of terms used in signing in with Claude**

Signing in with Claude is a Beta Service, meaning prerelease software offered under a developer's agreement with Anthropic (the Commercial Terms of Service, for example) and the Service Specific Terms. Endpoints, parameters and behavior can change during the beta, and the feature might not be suitable for production use.

**Claude Platform OAuth.** The system that the feature is built on. Every sign-in runs as an OpenID Connect (OIDC) authorization code flow with Proof Key for Code Exchange (PKCE).

**OpenID provider.** The role that Anthropic plays in that flow.

**OAuth app.** The registration that represents a developer's product and supplies its client ID. A single registration is shared by the developer's connector in Claude and by the product itself.

**Approval page.** The page that Claude displays once the user has picked Claude, from a connector or a login page, and signed in. It names the app and lists the request: an identifier for the user's account, plus the email address and name when the developer asks for them. Approval sends the browser back to the developer's server.

**ID token.** The signed token that the app receives after approval, carrying the details that the user approved.

**Claude organization.** Something a user can lack when the request covers only the identifier, email address and name. The exception is an app that is limited to the developer's organization.

**Offline access.** What an app asks for when it wants new ID tokens after the sign-in, for example to confirm that the user's access hasn't ended.

**Sign-in connection.** The result of a sign-in with offline access. The developer can end it, and so can the user.